Typing `/deploy` in Claude Code can pull in a prepared workflow, and Claude can also load such material by itself when it is relevant to the work. The content may execute right in your conversation or separately, in isolated context, through a subagent. What makes this possible is a markdown file of instructions, workflows, or knowledge called a skill, which is the most flexible extension that Claude Code offers.